**An MCP course of about 1.5 hours with a completion badge**

About an hour and a half is enough time to work through 11 lessons and a single quiz on advanced capabilities of the Model Context Protocol (MCP), with a completion badge available at the end. Those figures describe "Model Context Protocol: Advanced topics", the Claude Academy course that goes past MCP basics.